**Checking readiness for the MCP course**

A learner who has written basic Python, understands how async/await patterns work and is familiar with API concepts has the background to study the Model Context Protocol (MCP) on Claude Academy. One more item is needed: later lessons involve running a chat application, and that calls for an Anthropic API key. With those in place, the learner meets the prerequisites of "Introduction to Model Context Protocol".